**A silent Claude Code installer, and how to tell that it succeeded**

Seeing nothing on screen while the native Claude Code install command runs is expected, because the command gives no progress output as it downloads. Proof of success comes afterward: in a freshly opened terminal window, a printed version number from `claude --version` shows that the installation is working. Should the shell answer instead that `claude` is `not recognized`, or report `command not found`, the next step is to check the PATH.